Ask one question before kicking off a Claude Managed Agents (beta) session: is the job a single deliverable that can be checked? A pull request, a report and an artifact all qualify. For such jobs the default is to hand over a rubric, meaning the criteria the result must meet, so that the harness grades every iteration and the agent revises until the work passes. The event that does this is `user.define_outcome`, used instead of `user.message`. A kickoff must not send the two together.